Late on a Sunday, a graduate student named Tomás is stuck. He cloned Anthropic's collection of sample applications, followed the setup steps for the Financial Data Analyst project, and still has questions. He wants to know where he can talk to other people about it and where written help is kept.

The README of Claude Quickstarts (`anthropics/claude-quickstarts` on GitHub), a set of starter projects for the Claude API, lists two places under "Community and Support":

- The Anthropic Discord community, at https://www.anthropic.com/discord, is for discussions and support.
- The Anthropic support documentation, at https://support.anthropic.com, is for additional help.

Tomás can join the Discord community to discuss his questions and ask for support there. For further help in written form, the Claude Quickstarts README sends him to the support documentation at support.anthropic.com.